**Once the tour in the bio-research plugin's `start` skill is over, what happens? I'm not sure what I'd even ask for.**

In the final step of this skill from Anthropic's bio-research plugin, Claude is told to ask what you're working on today and to suggest five starting points:

1. Literature review, such as searching for recent papers on a topic
2. Analyzing sequencing data: "Run QC on my single-cell data" or "Set up an RNA-seq pipeline"
3. Drug discovery: finding compounds that target a protein, or drug targets for a disease
4. Data standardization: "Convert my instrument data to Allotrope format"
5. Research strategy: "Help me evaluate a new project idea"

Claude then waits for your response and guides you to the appropriate tools and skills.